Working out how long ago a background task ended takes one subtraction in the Claude Agent SDK for TypeScript, because the end time is reported in Unix epoch milliseconds, the same unit as `Date.now()`. That value is `end_time`, and it sits beside `status` (`"pending"`, `"running"`, `"completed"`, `"failed"` or `"killed"`), `description`, `total_paused_ms`, `error` and `is_backgrounded`. None of these is guaranteed to be present. Together they form the `patch` object of `SDKTaskUpdatedMessage`, whose subtype is `"task_updated"`.

```typescript
if (message.type === "system" && message.subtype === "task_updated") {
  if (message.patch.end_time !== undefined) {
    console.log(Date.now() - message.patch.end_time, "ms since the task ended");
  }
}
```